**How to assemble the request that carries a tool result when thinking is on**

Suppose a travel assistant built on the Claude API has thinking enabled, runs on Claude Haiku 4.5, and offers a flight lookup tool. Claude has just answered a traveler with three blocks: a thinking block holding its reasoning, a short text response, and a tool use request. Your application ran the lookup and now has to report back.

1. **Start from the whole first turn.** The follow-up input contains every block so far: the tools configuration, the user message, and the three blocks Claude produced.
2. **Leave the thinking block in place.** It has to be returned together with the tool results it corresponds to.
3. **Copy it exactly.** Send the entire block unmodified, signature included. The API checks cryptographic signatures to confirm that a thinking block is authentic, so do not shorten, reword or rebuild it.
4. **Append the `tool_result`** with the flight data.
5. **Count the thinking tokens in your space estimate.** Claude Haiku 4.5 strips previous thinking blocks, which makes it tempting to assume that the reasoning is already gone. It is not: the block tied to a tool request remains in the input beside its result, and occupies the context window, until the next user turn.

Then write the response handler for what comes back. Unless interleaved thinking is enabled, Claude Haiku 4.5 replies to the tool result with text alone and does not think again before the next `user` message. Interleaved thinking is the feature that lets Claude reason between tool calls. A handler that insists on finding a thinking block in this reply would be expecting something the request does not produce.